**Renewal for Chat and Chat + Claude Code seats**

Chat and Chat + Claude Code seats, legacy seat types on usage-based Claude Enterprise plans, last until the organization's next contract renewal. At that renewal the plan automatically transitions to the single Enterprise seat model. Every user moves to the Enterprise seat, whichever of the two legacy seats the person held before. Questions about an upcoming renewal can go to the organization's Anthropic Contact or the Sales team.